**What still runs under `permissions.denyInsteadOfPrompting`**

`permissions.denyInsteadOfPrompting` (Claude Code v2.1.319 or later) denies the tool calls that would otherwise wait on a permission prompt, and leaves approved calls alone. A call goes ahead if an allow rule, your permission mode, or auto mode's background classifier approves it. To allow most of the calls that would otherwise prompt, answer them from a `PermissionRequest` hook.